The setup script for a hiking-trail app's route-checking agent contains a line that generates a random string and exports it as `ANTHROPIC_WORK_SECRET`. Its author reasoned that every secret must be created by someone on the team. This one isn't, and the line should go.

In Claude Managed Agents self-hosted sandboxes, a worker on your infrastructure claims work items from Anthropic's queue. Anthropic issues a per-session `secret` on the claimed item. That value posts the session's events and reads and writes the memory stores attached to the session.

The trail app runs tools in-process, inside the worker that claimed the item, so the worker picks the secret up from the work item with no configuration. Forwarding it by hand is needed only when each session gets its own sandbox. In either design the secret belongs solely in the sandbox serving that session, never in images, shared volumes or logs.